**Claude Code Q&A: the prompt input undo shortcut**

*Ctrl+Z undoes what I typed at the Claude Code prompt, like everywhere else, right?*

It did when the feature first shipped, but the key moved twice afterwards. Version 1.0.33 introduced prompt input undo on Ctrl+Z and on the vim `u` command. In 1.0.44, Ctrl+Z was changed to suspend Claude Code, which you resume by running `fg`, and undo was reassigned to Ctrl+U. Version 1.0.45 then moved undo again, to Ctrl+_, to avoid breaking the existing Ctrl+U behavior. That last choice matches the undo shortcut in zsh. The order was Ctrl+Z in 1.0.33, Ctrl+U in 1.0.44 and Ctrl+_ in 1.0.45.